**Four ways a schedule goes quiet**

A scheduled deployment in Claude Managed Agents (beta header `managed-agents-2026-04-01`) starts agent sessions on a cron schedule until it is paused or archived. Either state can be entered on request or automatically, which gives four cases.

*Paused on request.* The Python SDK call `client.beta.deployments.pause(id)` suppresses scheduled triggers from that moment on and marks the deployment with `paused_reason: {"type": "manual"}`. It does not interrupt sessions in progress, and manual runs remain allowed.

*Paused automatically.* One cause is an archived subagent. The next trigger writes a failed deployment run, the record of a trigger attempt, with `agent_archived_error`, and the deployment pauses. The owner removes or replaces the subagent in an agent update, updates the deployment with the same agent ID in `agent` so that it adopts the latest agent version, and then unpauses.

*Archived on request.* Calling `client.beta.deployments.archive(id)` ends the schedule for good, and the deployment cannot be modified afterwards. Pause is the operation for any stop that may need undoing.

*Archived automatically.* The deployment follows its own agent. Archiving that agent archives the deployment within the same operation. Deleting the agent delays the outcome until the next scheduled trigger detects that the agent is gone. Neither path records a deployment run, and no further sessions are created.

The two automatic cases are easy to confuse because both can begin with an archived agent. Losing a subagent yields an error record and a recoverable pause, while losing the deployment's own agent yields no record and a terminal state.

Clients that don't use an SDK reach the lifecycle operations with these requests:

```
POST /v1/deployments/{deployment_id}/pause
POST /v1/deployments/{deployment_id}/unpause
POST /v1/deployments/{deployment_id}/archive
```